**Q: Can a maintainer just pull a Stable MCP extension? I'm depending on one and want to know how much process stands in the way.**

Withdrawal by an Extension Maintainer applies to Experimental and Beta extensions. A Stable one goes through deprecation instead. Under SEP-3392, the Model Context Protocol's Extension Lifecycle process (created 2026-09-25), a Stable extension is deprecated by an Extensions Track SEP, and that deprecation carries the requirements, the minimum window and the Tier 1 SDK obligations that SEP-2596 sets for a core feature.

While deprecated, the extension stays under `specification/stable/`, so the directory alone will not tell you that it has been deprecated. It moves to `specification/archived/` when it is removed. The Core Maintainers also keep their SEP-2133 authority to modify, deprecate, archive or remove any extension.